Centralized and decentralized architectures are the two fundamental coordination concepts around which multi-agent systems organize, according to Anthropic's guide "Building Effective AI Agents" in its chapter on common architecture patterns. A multi-agent system is one in which several specialized AI agents share a task. The guide says that each of the two architectures addresses different coordination challenges and different use cases.